A dialog that asks "Are you sure?" above "OK" / "Cancel" buttons names neither the action nor its effect. A clearer version asks "Delete 3 files?", states the consequence with "This can't be undone", and offers buttons labeled "Delete files" / "Keep files". The rules behind that version (a clear action, described consequences and buttons labeled with the action) are the confirmation dialog pattern in the ux-copy skill of Anthropic's Design plugin.